A podcast production app wants a progress gauge showing how much of its research agent's token allowance is left. The developer prints `response.usage` in Python, searches for a remaining amount, and finds nothing.

That result is expected. The app uses a task budget, the Claude Platform beta feature (header `task-budgets-2026-03-13`) that gives Claude an advisory token allowance for an agentic loop. Its countdown is visible only to the model. API responses have no remaining-budget field, the `usage` object carries no `task_budget` information, and the SDK has no accessor for it.

For the gauge, the developer tracks spend client-side by summing token usage across the requests in the loop. When carrying a budget across compaction, which summarizes earlier conversation content, the app can pass its own figure forward in the optional `remaining` field of `task_budget`.